Lucia manages laptops for a design agency that runs Claude Desktop on an LLM gateway. Several machines are on old versions, and the developers also work on remote servers where her team installed Claude Code by hand. She asks whether the stragglers can wait.

They should be updated before February 16, 2027, when Claude Code's built-in safety check for Auto mode ends. Auto mode is the mode in which Claude's actions are reviewed and risky ones blocked. Every device needs Claude Desktop 19.9903.1 or later. On earlier versions, turns in Auto mode can fail once the check has ended, showing an error such as:

```
Auto mode needs a newer version of Claude Code
```

Order matters for Lucia. Since her agency installs Claude Code on its SSH hosts itself, those hosts get updated first, and Claude Desktop on the laptops follows.